**Is the Compliance API toggle in Claude Console harmless to flip off for a bit? I figure it only blocks API reads.**

It does more than that: turning it off stops most activity from being recorded. Whatever goes unrecorded while the Compliance API is off can't be recovered later, so even a short pause leaves a permanent gap in your history.

As for who can do it, an organization admin can switch off the **Compliance API** toggle in a standalone Claude Console organization (one with no parent organization) that doesn't have Enterprise Frontier Safeguards. Events recorded before the pause aren't deleted, and recording resumes when the toggle goes back on, but the interval in between isn't filled in afterward.